Does a team have to pick a particular Claude model, say `claude-haiku-5-5` or `claude-opus-5-6`, before it can pass retrieved passages with source labels? It doesn't. What varies is which API is listed on which platform, and each listed pairing shows Available for all models. The feature in question is search results, sent as `search_result` content blocks. Zero data retention is a separate matter, where restrictions apply to Covered Models.